**Q: We already send Claude Desktop telemetry to our OpenTelemetry Collector. How do I keep it around so I can study usage later?**

Have the collector write the logs to files. Claude Desktop on third-party (3P) exports session activity to your own OpenTelemetry Collector, and the collector can store the export's logs in one of two places. The file exporter writes them to a local folder, and the S3 exporter writes them to an S3 bucket. Both exporters belong to the OpenTelemetry Collector's contrib distribution.

Restrict who can read the folder or bucket. The records identify each user, and with content capture (`otlpContentCapture`) on, they also hold content such as prompts and Claude's answers.